A museum network's platform team has a simple habit: it adopts a vendor feature only after the beta label comes off. A developer there keeps a tracker of Claude features that the team is waiting on, and one row, for the security area of its Claude Enterprise organization, has said "beta, revisit later" for a while.

That row can change. Security center went out of beta on December 9, 2026, for Claude Enterprise organizations. Since the museum network runs Claude Enterprise, the change applied to it, and the team's reason for waiting ended on that date. The tracker should keep the condition next to the status: the announcement named Claude Enterprise organizations. For a developer who works through the API, the related topic to read up on is security posture in the Compliance API.